About 90% of agent-written connectivity code arrived ready for engineers to review, and the other 10% required cleanup. The job of connecting to a new exchange shrank from four weeks to roughly one, which is 4x faster and a 75% reduction in time to market. These numbers are the trading firm Optiver's own account of building exchange connections with Claude.